To retrieve the stored files of a single plugin version, a Claude Enterprise organization sends a `GET` request to `/v1/organizations/plugins/{plugin_id}/versions/{version}/content`. What comes back is that version's `.zip` archive in unaltered form, matching the stored copy exactly. Callers should know that fetching a Plugin out of a member's personal plugin marketplace may leave a record on the Compliance API activity feed. Anthropic's Plugins API names this operation Download Plugin Version Archive.